Players of a crossword app ask for one-line nudges most of the time and a full explanation of a cryptic clue occasionally. The developer has been adding "be brief" or "think hard" to prompts and wants a real control.

The Claude API's effort parameter is that control. It governs token usage by trading response thoroughness against efficiency, so nudges can lean toward efficiency and explanations toward thoroughness.

Availability came in two steps. On November 24, 2025, effort launched in beta for Claude Opus 4.5. On February 5, 2026, it stopped requiring a beta header and gained support for Claude Opus 4.6. That release also made effort the replacement for `budget_tokens`, the manual thinking setting, for controlling thinking depth on new models. If the app runs on Claude Opus 4.6, the developer sets effort instead of `budget_tokens` and sends no beta header for it.